Tomasz runs a tutoring app in which a conversation with Claude can last a whole afternoon. To keep the history short, he wrote his own "please summarize the above" prompt and splices the answer into the message list at the end of each lesson.

The Claude API offers compaction for this in the `compact-2026-09-04` beta, and the Anthropic TypeScript SDK supports it. Compaction means swapping earlier messages for a summary, and with this beta the developer chooses the moment. Tomasz sends a request that includes the `compaction` param of `messages.create()`. The response is a single `compaction` block, and that block then takes the place of the messages it summarizes.

He should not expect an answer for the student from the same call. A compaction request returns only the compaction block and never a reply. In the SDK's tool runner, `runner.compactBeforeNextTurn()` performs these steps for him.